The MCP Scientific Computing Interest Group includes reproducibility and provenance in its scope. Under this heading the group considers how to capture what is needed to reproduce a computational result obtained through the Model Context Protocol (MCP). The charter names the parameters, the software versions, the solver versions and other inputs as the things to be captured.